**Is AI Fluency for Scientists (beta) the right course for you?**

AI Fluency for Scientists (beta) is a Claude Academy course that teaches scientists to approach their work in an AI-fluent way. These four checks help you decide whether to take it.

*Your field.* The course is written for working scientists in the life sciences, and it covers bench, computational and clinical researchers alike. You can start with no AI experience.

*Your time.* There are 40 lessons, totalling about 3 hours. A single lesson runs 2 to 7 minutes, so the course can be taken in short sittings. Most lessons are hands-on exercises in Claude, so plan to be typing and not only reading.

*What you want to be able to do.* Take the course if any of these three abilities is missing from your practice:

- getting help with the analysis of sensitive data while not sharing the data itself
- requesting answers you can check, with the code, the assumptions and the sources on display
- handing off an entire workflow and testing whether the result deserves your trust

*What you want to keep afterward.* Learners build three things: a workspace in which Claude already knows their research, so they can stop explaining it; an agent that finds new papers in their field and reports every week; and a five-task benchmark that shows whether a new model is better at their work.

If you need a credential, note that the course is in beta and awards no completion badge.